People who want to locate artifacts that colleagues have shared in Claude, and then build on that work, got a dedicated place to do so on December 9, 2026. On that date Anthropic's Claude changelog introduced a new page, released as a beta on both web and desktop and filed under the Artifacts feature. The page is called Explore.